**Flattening: turning a Claude tool loop into one batch request**

Flattening converts a multi-turn tool-use loop, in which Claude calls a tool, reads the result and continues, into a single request. The application pre-fetches the inputs that the tools would have returned and supplies them up front. Its purpose is to make the workload fit the Batch API, the Claude cost lever for work nobody is waiting on. Avoid the technique when the flattened form changes how the model reasons, and avoid batching altogether when a user is waiting.